**What can I do with message batches under `client.beta` in the Anthropic Python SDK? Also, are cancel and delete the same thing?**

They are separate calls on `client.beta.messages.batches`. Three methods return a `BetaMessageBatch`:

- `create(**params)` sends POST /v1/messages/batches.
- `retrieve(message_batch_id)` sends GET /v1/messages/batches/{message_batch_id}.
- `cancel(message_batch_id)` sends POST /v1/messages/batches/{message_batch_id}/cancel.

By contrast, `delete(message_batch_id)` sends DELETE /v1/messages/batches/{message_batch_id} and returns `BetaDeletedMessageBatch`. To see your batches, call `list(**params)`, which sends GET /v1/messages/batches and returns `SyncPage[BetaMessageBatch]`.

```python
batch = client.beta.messages.batches.cancel(message_batch_id)
deleted = client.beta.messages.batches.delete(message_batch_id)
```

Here `client` is the SDK client and `message_batch_id` identifies the batch.